**Q: How does bump-plugin-shas decide a pin is out of date?**

It compares two commits. For each external entry in `marketplace.json`, the `bump-plugin-shas` action from anthropics/claude-plugins-community resolves an upstream tracking target and checks it against the entry's pinned `sha`. By default the target is the upstream repository's HEAD, found with:

```
git ls-remote <url> HEAD
```

The exception is an entry flagged `releases-only` in the JSON file named by the `tracking-config` input. For such an entry the target is the commit of the latest published GitHub release instead of HEAD. An entry whose pin is stale against its target becomes a candidate for a bump.